**Three repository permissions, zero account permissions**

Three repository permissions and no account permissions make up the baseline for a hand-built GitHub App in this setup. Pull requests, Issues and Contents each have to be set to Read & Write, while the account permissions area can be left empty. An app configured this way meets the minimum that the anthropics/claude-code-action setup guide lists for a manually created custom GitHub App working with the Claude Code Action.